# Delivering output that arrives too late: a guide for long conversations

Long-running agents on the Claude Messages API often hold tool output that the conversation can no longer accept. With async tools, a call that was first answered with `status: "running"` takes late results, but only while the call is open and still present in the conversation.

**The call has already ended.** A final result closes a call for good, and anything sent afterwards has to be dropped. The API reports `was sent after the call ended` when a running result and then a final one came earlier. It reports `each tool_use must have a single result` when no Claude response separates the final result from the extra one. It reports ``unexpected `tool_use_id` found in `tool_result` blocks`` when the very first result was final.

**The call can't be found.** That last message has several causes, so check first whether `messages` include a `tool_use` block whose `id` equals the result's `tool_use_id`. If so, the call was never async. If not, the ID is wrong, a message thread contains the call, or the messages with the call were removed.

**The call was removed.** This happens when you trim history or discard the messages before a `compaction` block. Restore those messages from your own copy, both the call and its results. Without a copy, drop all results of that call.

**Getting dropped output to Claude.** Claude doesn't receive what you drop. If it still needs the output, a later tool call can return it. For example, an indexing agent can offer a `job_status` custom tool whose result includes the output that was dropped.